A crossword publisher's assistant generates grids in a slow job, and after each pause its loop replies with a bare "ok." That word doesn't tell Claude whether a grid came back, time ran out, or nothing was pending.

For async tools on the Claude API, Anthropic recommends specific `content` for the `tool_result` that answers a call to the wait tool. The wording tells Claude how the wait ended, and the API doesn't check it. A late result is a later `tool_result` for an earlier slow call.

- The message includes a late result, whether running or final: `A result arrived.`
- It includes none, and a call is still running: `No news. The wait ended after {seconds} seconds.`
- It includes none, and no call is left running: `No call is running.`

Replace `{seconds}` with the whole seconds that the loop left the wait call unanswered, or `0` if it answered at once. The model must support async tools.